Readers who worry that published Claude coding results were helped by tasks seen in training have one documented test to consult. Among the public benchmarks in the Claude Platform guide "Optimizing for cost and intelligence," Anthropic describes looking for signs that models recalled problems on a Scale AI benchmark. It is the one introduced in 2025 under the title "SWE-Bench Pro: Can AI Agents Solve Long-Horizon Software Engineering Tasks?", known as SWE-bench Pro. The guide still advises confirming its comparisons on your own tasks.